**Keeping a prompt from reaching Claude in Claude Code**

Suppose a user presses send and, instead of an answer, finds their text back in the prompt input beside the message `Prompt dropped by a hook: Add a ticket number`. A Claude Code mod caused that. One of its hooks (JavaScript event handlers) handled the submitted prompt, skipped the call to `next` that would have handed it onward, and returned its reason in a `drop` field. The event to handle is `prompt.submit`, and the prompt's text is in `e.text`.

```javascript
on('prompt.submit', async ($, e, next) => {
  if (!/#\d+/.test(e.text)) return { drop: 'Add a ticket number' }
  return next(e)
})
```